A score of 1-2 means "Building foundation," 3-4 means "Growing capability," and 5-6 means "Transformation ready." Retailers apply this six-point scale to eight areas of their organization when judging how prepared they are for AI. The areas are store technology readiness, vendor and partner ecosystem, brand and content governance, peak season resilience, merchandising and planning systems, omnichannel integration, customer data infrastructure, and executive commitment. Together the scale and the eight areas form the organizational readiness matrix that Anthropic published in its Enterprise AI Transformation Guide for Retail.